**How much does the hosting choice in Microsoft Foundry matter for async tools? We're on the Azure-hosted option.**

It cuts the model list in half. Async tools on the Messages API let Claude continue while your application finishes a slow tool call. Microsoft Foundry (hosted on Azure) offers them for seven models: Claude Opus 5.5, Claude Opus 5, Claude Opus 4.8, Claude Sonnet 5.6, Claude Sonnet 5.5, Claude Sonnet 5, and Claude Haiku 5.5.

Microsoft Foundry (hosted on Anthropic) offers them for fourteen. The seven extra models there are Claude Opus 5.6, the three Claude Fable models (5.2, 5.1, and 5), and the three Claude Mythos models (5.2, 5.1, and 5). None of those seven supports async tools on the Azure-hosted option.